A feasibility lead at a biotech sponsor is drafting a protocol, the written plan for a clinical trial, and her director asks a hard question: which sites are likely to meet the study's patient enrollment goals? She needs an answer while the plan is still being shaped.

Her company is a Medidata Intelligent Trials customer, which matters here. Medidata's MCP Connector for Claude includes a tool called Predictive Site Ranking, and it is meant for Intelligent Trials customers. According to the Claude marketplace listing, it enables them to predict which clinical trial sites align with enrollment goals, and the stage it is described for is protocol planning, which is exactly where she stands. The output is a prediction expressed as a ranking of sites. The connector's second tool, Platform Help, answers documentation questions about Medidata products and does not address site choice.